`items.auto_raise` is a nested attribute on rows of `anthropic_beta_effective_spend_limits`, a data source in the public beta Anthropic Terraform provider. It is the `auto_raise` of the limit that the row's `spend_limit_id` identifies. The attribute is `null` unless two conditions hold: the row's `source` is the member's own per-user limit (type `user`), and that limit has an automatic raise.

```hcl
data "anthropic_beta_effective_spend_limits" "all" {}

output "raised" {
  value = [for row in data.anthropic_beta_effective_spend_limits.all.items : row if row.auto_raise != null]
}
```